**The MCP team just shipped another scope. Am I finished once the client scope exists?**

*Our Keycloak realm for self-hosted Claude Managed Agents is already live. I added the role and the client scope and attached it as optional.*

Two tasks remain, and they apply only to scopes added after the first setup. Assign the new role to any users that the scope's agents already have. Then run the role removal test: for each role, remove only that role from a test agent's user, and have the agent call a tool that needs it. The session's deployment log must have `did not accept`, and the same call must work once you undo the change. Each call needs a new session and a vault credential with every scope. Delete the test agent's user afterward.